Two edits are planned for a car-rental support bot's Terraform code. One gives a Claude workspace a clearer address in the configuration. The other converts a workspace from `anthropic_workspace` to `anthropic_beta_workspace`. The developer hopes one mechanism will do both without archiving anything.

A `moved` block handles the first edit. With the Anthropic Terraform provider, it changes a resource's address and leaves the resource unarchived.

It can't handle the second, because that edit changes the resource's type. A `moved` block that tries it stops the plan with this error:

```
Unable to Move Resource State
```

The conversion has its own procedure. The developer follows the steps on the `anthropic_beta_workspace` reference page for the `anthropics/anthropic` provider on the Terraform Registry.